**Four kinds of ID in one Claude Tag script**

*Q: I inherited a script full of `T01…`, `C05…`, `slch_…` and `slws_…` strings. Which goes where?*

Two belong to Slack and two to the Claude Tag API, the beta API that Claude Enterprise organizations use to manage Claude in Slack.

- `T01ABCD2EFG` is a Slack workspace ID. Pass it as the `slack_workspace_id` filter when you list channels.
- `C05HJKL6MNP` is a Slack channel ID. Pass it as the `slack_channel_id` filter.
- An `slch_` ID identifies a channel in an update. The filtered channel list returns it.
- An `slws_` ID identifies a workspace in an update. List Slack Workspaces returns it.

In short, Slack's IDs find a channel, and the `slch_` and `slws_` IDs are what update requests take.